`CLAUDE_CODE_MCP_TOOL_DISCOVERY` is a Claude Code environment variable, available in v2.1.333 or later, that controls what MCP (Model Context Protocol) servers are told about tool search and Code Mode. With the value `1`, Claude Code tells most MCP servers when either feature is on by placing `com.anthropic/tool-search` and `com.anthropic/code-mode` keys in the `_meta` of its `tools/list` requests. With `0`, the keys are left out; this matters because Claude Code can send them by default. Project and local settings can't supply this variable, since it is ignored there.

```bash
export CLAUDE_CODE_MCP_TOOL_DISCOVERY="1"
claude
```